Links to interesting tools pile up in a strategy lead's team chat every day, then scroll away before anyone files them. She wants an organized view of the market. Clay, the sales outreach company, handled a similar problem internally, according to Anthropic's case study, which calls the use case market landscape categorization. It ran in three steps. Clay parsed Slack messages for the URLs of relevant tools. It then scraped information with Claygent, its AI research agent. Finally, it used Claude to categorize that information into a Notion database.